A brand manager at a beverage company hears that the agency running her customer interviews has started using an AI tool to get through its analysis faster. She wants to know who makes the tool and what it runs on. The tool is Quillit, a product developed by Civicom. Quillit uses Claude, Anthropic's AI model, through the Claude Platform to streamline the qualitative research process for market researchers. Qualitative research here means work such as in-depth interviews and focus groups, along with transcribing, analyzing and reporting what participants said. Anthropic's case study on Quillit lists it as a small company in the professional services industry, located in North America.